`environment_id` and `agent` are the two required fields of the CreateSession request body in Claude Managed Agents, a beta that uses the header `anthropic-beta: managed-agents-2026-04-01`. The `agent` value refers to an agent that was already made with CreateAgent, and `environment_id` refers to an existing environment. CreateAgent therefore comes first in the sequence. The smallest body looks like this:

```json
{
  "agent": "agent_abc123",
  "environment_id": "env_abc123"
}
```